**Which transcript storage refusals can I fix myself, and which need Anthropic? My EFS roles don't have fixed names.**

For an Enterprise Frontier Safeguards (EFS, in beta) Amazon S3 bucket whose IAM roles don't have fixed names such as `anthropic-efs-ingest`, a refusal under **Safety Case and Transcript storage** is normally yours to resolve: fix what the failed checks list, then save the workspace again. Contact your Anthropic account team in these three cases:

- The only failed check starts with "Another organization's External Storage".
- The message says that the bucket can't store Cases and transcripts.
- The message says that storage can't be attached for transcripts yet.

A bucket whose roles do have fixed names is different, because it can't receive Transcripts and Safety Cases at all.